Phone numbers assigned to a Zoom Phone SMS campaign have opt statuses, and an integration can both view and change them. Updating the statuses takes the `PATCH` method, under the operation ID `updateNumberCampaignOptStatus`. Listing them takes `GET`, under `getNumberCampaignOptStatus`. The Zoom plugin's inventory of the Zoom Phone API places the two calls on one campaign-scoped endpoint: `/phone/sms_campaigns/{smsCampaignId}/phone_numbers/opt_status`.